**`--session-stop-grace-sec`**

`--session-stop-grace-sec <n>` sets how long the Claude Code self-hosted runner waits for the Claude process to exit cleanly after a session ends, before it force-kills the process. The default is 5 seconds. Raise the value if the child's own `SessionEnd` hooks need more time. The paired variable, `SELF_HOSTED_RUNNER_SESSION_STOP_GRACE_MS`, is in milliseconds. The runner belongs to self-hosted environments, which are in public beta on Team and Enterprise plans.

```
--session-stop-grace-sec 20
```